Adding an OpenTelemetry destination from Python code instead of the Claude Console means supplying the OTLP endpoint's URL, the headers that authenticate with it, a content mode for traces and the workspaces to cover. The request goes through the Admin API, so it has to carry admin credentials. Bear in mind that after delivery your chosen service, and not Anthropic, holds the trace data under its own retention and access controls. The Anthropic SDK method is `client.organization.telemetry_destinations.create`, and its result exposes the new destination's `id`:

```python
client = anthropic.Anthropic()

destination = client.organization.telemetry_destinations.create(
    endpoint_url="https://gateway.example.com/otlp",
    headers={"authorization": "Bearer YOUR_OBSERVABILITY_API_KEY"},
    traces={"content_mode": "metadata_only"},
    workspaces={"type": "all"},
)
print(destination.id)
```